**We're moving the same Claude workload from the first-party API to Microsoft Foundry next quarter. Can my savings plan carry over unchanged?**

Check each item against the new platform first. A cost lever (one way of cutting spend, such as caching or batching) that works on the first-party Claude API isn't guaranteed to exist on Bedrock, Vertex, Foundry, Claude Platform on AWS, or Claude Models on Google Cloud (Anthropic managed). Availability also shifts between releases, so look it up rather than assuming. Any lever the target platform lacks comes out before you estimate savings, because ranking something that can't ship there is wasted work. Keep a record of it: put it under "skipped" in the plan and give the availability reason, so a reviewer sees why it has no number.